**Visible or invisible access to Zoom meeting media**

Whether an application should appear in a Zoom meeting decides which skill to use, per the Zoom plugin's meeting-bots guide in anthropics/knowledge-work-plugins. A bot built on the Meeting SDK for Linux (the `meeting-sdk/linux` skill) is not hidden: it joins as a visible participant. If the requirement is to reach the meeting's media invisibly, with no participant bot on view, the guide points to `zoom-rtms` instead.